**Q: I've planned many trips and I don't want another top-attractions roundup. What does Claude actually do with my preferences, and what do I get back?**

For a travel itinerary, Claude searches the web for current recommendations and then filters that research through your specific criteria. It picks out things like the architecture styles, food experiences and museums you care about instead of compiling a comprehensive attraction list. From there it builds a day-by-day plan with realistic timing, actual walking distances and backup options. The itinerary comes in an editable format, so you can update it as your plans change.